**Q: Admin here. What does "copying" a user's Claude Desktop on 3P data involve, and which machines qualify?**

In Claude Desktop on third-party (3P), a copy is an administrator's job: you copy the user's application-data directory and related folders from the old device to the same paths on the new device. The method is available on devices that get their configuration from MDM, either directly or through a bootstrap server, or from the Enterprise Admin Console. Both devices must run the same platform (macOS, Windows or Linux), and the new device needs the same OS user name and home-directory path. A copy moves more data than an export and import, but it replaces the user's data already on the new device.